**The Agent Battle admin buttons compared**

In Agent Battle, the Minecraft workshop on Claude Managed Agents from Anthropic's `anthropics/cwc-workshops` repository, the host works from a web panel at `/admin`. The presenter runbook, `HOST.md`, states that an event server with a stable public URL is the single requirement, and that tasks such as opening the scoring window, resetting the board and watching connections call for no shell, SSH or on-call engineer. Four buttons control scoring and results, and they treat existing scores differently.

| Button | When it is used | Effect |
|---|---|---|
| **Open window** | At GO, with a chosen duration | Scores count only while the window is open |
| **Open window**, clicked again | After opening too early or too late | The clock restarts from now, and scores posted before the new window started are dropped |
| **Close window** | At wrap-up | The board freezes for the prize ceremony |
| **Download backup** | Between cohorts, if the results are wanted | The results are saved before a reset |
| **Reset board** | Between cohorts, or before the event | The board is cleared, including junk or test rows |

Closing and re-opening therefore have very different consequences: the first preserves the board as it stands for the ceremony, while the second discards earlier scores. For a changeover between two groups, the order is **Download backup** (when the host wants the results), then **Reset board**, then **Open window** for the newcomers.

The audience does not see this panel. The projector carries the cast view at `EVENT_URL/`, the root of the event server's address, which shows the join QR code and steps until scoring begins.